**I build on `McpServer` in TypeScript. Did the SEP-2106 reference work only loosen the types, or does the high-level API handle non-object outputs too?**

The high-level API was changed as well. The TypeScript SDK reference implementation of SEP-2106, the Model Context Protocol (MCP) proposal created on 2026-01-06, updated `McpServer` to support array and primitive `outputSchema`. An `outputSchema` is the schema that a tool's `structuredContent` result is validated against.

That update is on the branch `olaservo/typescript-sdk@sep-834-v1x`, published on npm as `@olaservo/mcp-sdk@1.25.2-sep834.4`. When a tool returns an array or primitive in `structuredContent`, SEP-2106 requires the server to also emit the serialized JSON in a `TextContent` block so that older clients can fall back to it. The proposal is Final and kept as a historical record, with the current MCP specification as the authority.